A museum's exhibit-label generator starts each agent job with a dozen opening messages. One night the ninth message is malformed and the request fails. The developer begins writing cleanup code to hunt for a half-built job containing the first eight messages.

That code has nothing to find. The generator creates sessions in Claude Managed Agents (beta), passing the messages in `initial_events`, the array of events sent to a session at creation. Validation of that array is all-or-nothing. If any event fails validation, the whole request is rejected and no session is created.

The eight valid messages therefore didn't start any work. Recovery consists of correcting the ninth event and sending the create request again with the full list of twelve, not only the events from the ninth onward.